Should a restaurant-booking agent go ahead and reserve the table when the stream died right after Claude asked for the reservation? The Python developer has the request in hand and needs a rule.

With the SDK thread helper for message threads (beta, header `message-threads-2026-08-12`), a stream that ends early leaves its finished blocks and received text in the conversation. If that kept part ends in tool calls, answer them in the next message.

The exception is a request with a strict tool or a JSON output format. In that case, don't run the calls, and don't continue the thread, even if the API stored the response. Start a new thread with a create request that leaves out the response and ends with the app's last message. The helper can keep the response, so if `thread.params` ends with that `assistant` message, remove it from `messages` first.